**Improving Claude's first draft of a planning workbook**

"Tighten the resource budget categories" is the kind of narrow request that improves a program design toolkit after Claude delivers its first Excel draft. Others target a single sheet in the same way, asking for icons that make the logic model more visual or for dropdown filters on the evaluation framework. Review the file first, then send such feedback over several rounds. This practice of iterating, instead of settling for the first version, is how the workbook moves toward portfolio quality.